**Q: My guess is that Claude with Webflow MCP just tells me what to change and I go and do it myself, probably starting from a blank design. Is that how it goes?**

No. With Webflow MCP, which connects Claude directly to the Webflow website platform, you describe what you want in plain language and the agent makes the change in your actual Webflow site. Its starting point is what the site already contains: the design system, the content and the data. If you ask for a new page, for example, the agent has your existing design system to work from. What it builds then opens in Webflow's visual editor, where you review and adjust the result before publishing.